A solar installer is moving two agents from the Claude API to Google Cloud. One answers questions from a public web form, and one adjusts crew schedules. The developer hopes to copy the old layout unchanged.

That layout followed the general advice for Claude Managed Agents (beta): put workloads with different trust levels in separate workspaces and limit each workload to one. Where possible, the limit is a Workload Identity Federation rule enabled only in that workspace; otherwise it is an API key scoped to it. A workload with access to several workspaces can act in any of them.

On Claude Models on Google Cloud (Anthropic managed), the boundary moves up a level. Google Cloud IAM controls access there, and an IAM role spans every workspace in a project. The web-form agent and the scheduling agent, along with their vaults, need separate Google Cloud projects.